A company's internal IT helpdesk bot gets a mix of turns: some are "thanks, that worked," and others are tangled network problems. The developer wrote a keyword filter to guess which turns deserve reasoning, because thinking tokens spent on trivial replies are waste.

Claude Opus 4.8 makes that decision itself when adaptive thinking is enabled. In that mode, Claude Opus 4.8 triggers reasoning only when a turn needs it, and it wastes fewer thinking tokens than Claude Opus 4.7 does at the same effort level.

For a fair comparison between the two models, the developer should hold the effort level constant. On Claude Opus 4.8, the effort parameter defaults to `high` across all surfaces, including the Messages API and Claude Code. A helpdesk request that leaves effort unset on Claude Opus 4.8 therefore runs at `high`.